**`tasks/result` reveals what input a task needs**

`tasks/result` is the call that tells a client which input a waiting Task requires in the persistent workflow example of Model Context Protocol proposal SEP-2322 (Multi Round-Trip Requests, created 2026-02-03). The earlier `tasks/get` response reports the status `input_required` but holds no input requests, so the client follows up with the `taskId`:

```json
{
  "jsonrpc": "2.0",
  "id": 3,
  "method": "tasks/result",
  "params": {
    "taskId": "echo_dc792e24-01b5-4c0a-abcb-0559848ca3c5"
  }
}
```

SEP-2322 reached Final status and is retained as history, and the current MCP specification holds the authoritative requirements.